**Objections and replies: moving a growing app's moderation to Claude**

A digital application stays safe, respectful and productive partly through content moderation. Claude, a large language model, can moderate the content that users generate, in place of a traditional ML or rules-based approach. Teams weighing that choice tend to raise similar objections.

**"We could train our own model."** Doing so takes significant engineering resources, ML expertise and infrastructure spending. A sophisticated moderation system built on Claude can be operational in significantly less time and at a much lower cost.

**"Then we should simply hire reviewers."** Human moderation systems cost even more than traditional ML methods. People excel at grasping what a post means, but content has to wait for their review.

**"Pattern matching is already fast."** Simple pattern matching and bag-of-words models often fail to capture tone, intent and context. Claude offers semantic understanding and quick decisions together, so a team that needs both is a good match for it.

**"Our rules are not settled yet."** Unsettled rules are an argument in Claude's favor. Once a traditional ML approach is in place, revising it is laborious and data-intensive. As product or customer needs evolve, Claude adjusts to modified or new policies, and extensive relabeling of training data is not required.

**"We are about to open in new markets."** Each supported language typically costs a traditional ML system either a separate model or an extensive translation process. A human operation has to hire staff fluent in every language that it supports. Claude's multilingual capabilities let it classify content in various languages without separate models or extensive translation, which streamlines moderation for a global customer base.